**`scan_failed` (Claude API Plugins error)**

`scan_failed` is an error code of the Claude API's organization Plugins resource, returned with HTTP status 400. It reports that a Plugin version did not pass its content scan and so cannot be served. The version concerned is the one named in `plugin_version_id`. The error's `details` are a `ScanFailedErrorDetails` object with two fields:

```
error_code: "scan_failed"
plugin_version_id: string
```